**Q: I'm new to licensing and keep hitting the phrase "User Product" in the GPL v3. What counts as one, and does a device sold to businesses escape it?**

In the GNU GPL v3.0, reproduced for FFmpeg 7.0.2 in THIRD_PARTY_NOTICES.md of anthropics/skills, a "User Product" is either a "consumer product", meaning tangible personal property normally used for personal, family or household purposes, or anything designed or sold for incorporation into a dwelling. Doubtful cases are resolved in favor of coverage. "Normally used" refers to a typical or common use of that class of product, whoever the particular user is and however they use it. Business sales alone are no escape: substantial commercial, industrial or non-consumer uses leave it a consumer product unless they are its only significant mode of use.